"It ran fine yesterday, and the upgraded server won't come up." An IT generalist at a regional brewery says this after trying a newer release of self-hosted Claude Managed Agents, which powers a batch-scheduling agent. The old release was 0.17.0. Staff log in through an in-house identity provider whose address was never put behind TLS.

The cause is in the issuer entry, the server setting that describes the identity provider. When a deployment upgrades from 0.17.0 or earlier and an `issuer_url` starts with `http://`, the new release doesn't start until that provider uses HTTPS. The move to HTTPS therefore comes first, while the old release is still running, and the upgrade follows.

One exception exists: the mock sign-in provider from the quickstart is exempt, so a trial setup that still uses it isn't blocked by this check.